A developer working on an inventory agent pastes a supplier API key with its last character missing. Saving it raises no complaint. Later, in the middle of a run, the supplier rejects a request, yet the agent keeps going.

This is how vaults, the credential store in Claude Managed Agents, behave for all credential types. A credential is stored as provided and is not validated until session runtime, so a successful create says nothing about whether the key works.

An invalid credential surfaces during the session as an authentication error or a downstream error. The error is emitted, but it does not block the session from continuing. A session that ran to the end may therefore have had a failing credential along the way.

The developer should watch for emitted errors during sessions, then fix the key by updating the credential's secret value, which is an updatable field.